Under a required Bash sandboxing policy, a shell command in Claude Code can still end up with the developer's own reach over files, credentials, and hosts. One way this happens is that the command matches an exclusion entry and runs outside the sandbox. Administrators can place such entries in managed settings, and developers can add further ones beyond the managed list, so the administrator's list isn't necessarily the complete one. The setting that holds these entries is `excludedCommands`.